Tasting notes for an online wine shop come from Claude, and the developer is hillclimbing, meaning she improves the prompt over repeated rounds. Her script reruns the original prompt each round and has a judge compare old notes with new ones, so the opponent differs every time.

Regenerating the reference silently changes what "win rate" means between rounds. In a pairwise eval, the baseline's outputs should be saved to disk once, for example as `baseline/ref/<id>.html`, and every later variant's fresh output judged against those frozen files. They are never regenerated.

A later variant may win close to 100% against that reference, at which point the metric stops telling variants apart. She then freezes that variant's outputs as a second reference. The original reference stays in place, and the report carries both win-rate columns forward.